A thread, in Claude Desktop on third-party (3P), is a task of a project that Claude starts from the project chat to handle one piece of work. Up to five threads of one project work at a time. Claude Desktop 20.12914.0 or later relaxes this: a project can exceed five until the threads at work across all projects reach one for each 3 GB of the device's memory. On a device with less than 18 GB, that cross-project total is six.